**What has to change in `cma-values.yaml` before I reinstall the sandbox chart on a GKE cluster that dropped `v1alpha1`?**

Very little. For self-hosted Claude Managed Agents, preparing the environment's sandbox values file comes down to one removal and one check. Take out `gke.sandboxAPIVersion` if you ever set it. Then confirm that `image.tag` or `image.references`, where present, matches the release that your server runs.

Leave every other value under `egress` and `gke` exactly as it is. Reinstalling doesn't remove old policies, so a recovery reinstall is the wrong moment to adjust those settings. If you run several environments, make the edit in the values file of each one that you reinstall.